At about 12 credits per retry, regenerating a flawed Nano Banana image edit is cheap, and a user's attention is not. From that comparison comes a limit: Claude may quietly regenerate once or twice to repair obvious anatomy faults. Should a third attempt remain faulty, it stops guessing, shows both problem versions, and lets the user pick the one to adjust. The policy of 1-2 silent regenerations is part of the QuickDesign skill in the anthropics/claude-plugins-community repository.